A finance analyst at a media company labels workspaces by cost center and hopes to rebuild those labels from the history of workspace creation. He writes a parser that looks for label names in each creation record and gets nothing back.

His parser isn't broken. In the Claude Compliance API, the `platform_workspace_created` activity returned by `GET /v1/compliance/activities` reports tags only as a number. Its optional `tag_count` field says how many tags the workspace had when it was created. Tag keys and tag values are never recorded in the activity.

So a record with `tag_count` of `3` confirms that the new workspace started with three tags, but it can't reveal which ones. The field is still useful for spotting workspaces created with zero tags. Because `tag_count` is optional and may be null, his code should allow for records that don't include a number.